**Checklist for taking a Claude request off global routing on Bedrock**

Ending dynamic global routing for a Claude call on Amazon Bedrock's `bedrock-runtime` endpoint starts with two checks. First, confirm which regional prefixes the model accepts. Second, confirm that the client sends to an AWS region inside the prefix's coverage, for instance `us-west-2` when the prefix is `us.`. The edit itself touches only the start of the model ID, so a request that read `global.anthropic.claude-opus-4-6-v1` now reads `us.anthropic.claude-opus-4-6-v1`. The result is a regional endpoint, labeled CRIS.